A platform engineer named Tomasz uses Claude Code through a third-party provider at work. He wants Claude to read his team's ticket tracker, so he tries to add the tracker's remote MCP (Model Context Protocol) server to claude.ai from the terminal. The command ends with `--web isn't available with`.

The `--web` option of `claude mcp add` creates a connector on a claude.ai account, and it depends on feature-flag fetching. Without that fetching, Claude Code stops and prints either `--web isn't available with` or `--web is off here`.

The fix depends on the cause. Someone who turned fetching off can turn it back on and rerun the command. In other cases, such as a third-party provider or a Claude apps gateway, the server belongs in the Claude Code configuration instead. Tomasz is on a third-party provider, so he adds the tracker with `claude mcp add --transport http`.